Most features of a genealogy website work, but the one that writes ancestor biographies fails on every attempt. Searching the codebase, the developer finds a forgotten constant holding `claude-opus-4-1-20250805`.

That ID belongs to Claude Opus 4.1, which Anthropic retired on August 5, 2026. From that date, all requests to it on the Claude API returned an error, so the biography feature has to call a different model. The recommended upgrade was Claude Opus 5, whose model ID is `claude-opus-5`; the developer puts that value into the constant.

There was one route left to the retired model, and it was for researchers: they can request ongoing access to Claude Opus 4.1 through the External Researcher Access Program.